A security analyst is asked to bring Claude Code into the same review process as the company's other developer tools. Her first idea is to have engineers save their terminal output to a shared folder at the end of each day.

Claude Code has a structured source for this. Its OpenTelemetry events are the audit data source for Claude Code activity, and they can be sent to a Security Information and Event Management (SIEM) platform. Events travel over the logs/events protocol, so the setup needs telemetry switched on and a logs exporter. For an OTLP destination that looks like this, with her own endpoint in place of the local one:

```bash
export CLAUDE_CODE_ENABLE_TELEMETRY=1
export OTEL_LOGS_EXPORTER=otlp
export OTEL_EXPORTER_OTLP_PROTOCOL=grpc
export OTEL_EXPORTER_OTLP_ENDPOINT=http://localhost:4317
```

To confirm that events flow, she can submit a prompt and look for the `claude_code.user_prompt` event.